**Q: My pull request to anthropic-sdk-typescript only changes `packages/vertex-sdk`. I assume my changelog line goes in that package's changelog. Is that correct?**

Yes. Each package in the anthropic-sdk-typescript repository has its own `CHANGELOG.md`, and the repository's CLAUDE.md has a pull request add its line to the changelog of the package that it changes. A change confined to `packages/vertex-sdk` is therefore recorded in that package's `CHANGELOG.md`.

One more rule applies if the pull request alters a public type. CLAUDE.md asks for such a change to be described in two places: in the type's doc comment and in the changelog line.